**What the memory tool does and what its SDK helpers add**

The memory tool gives Claude a directory of memory files in which it can store information and from which it can read that information in later conversations. It is a feature of the Claude Messages API. Memory tool helpers are the companion SDK helpers: they handle the memory tool's interface and the tool-use loop, which is the cycle of running a tool when Claude calls it and returning the result. With the helpers in place, storage is the only part the developer's code supplies.